Type annotations are the sticking point for a Java engineer adding an agent to an airline's lost-baggage desk software. She has started defining her own classes for agent data because she couldn't guess what the library calls its types.

The Anthropic Java SDK already has classes and builders for Claude Managed Agents, supported in beta, and it uses the name prefix `BetaManagedAgents`. Searching the SDK repository for that prefix brings up the names she was about to duplicate.

The `BetaManagedAgents*` pattern, where the asterisk stands for the rest of the name, appears in other Anthropic SDKs as well, marking somewhat different things:

- In Go, it marks event types.
- In PHP, it marks params.
- In C# and in Rust, it marks types.

A colleague who maintains the airline's Go notification service can therefore search for the same prefix to find the Managed Agents event types.